**`replayed: true` in a resumed stream**

`replayed: true` marks output that a stream is sending again. In Resumable Messages, a Claude API beta, a resuming request is one that sends back a resumption token to continue a paused turn. Its stream restarts the incomplete block from the beginning and flags the repeated output with `replayed: true`. Skip what the user has already seen, but do so in the display only. The block itself must be assembled from every delta, the replayed ones included.